# Structured Outputs in the Anthropic Ruby SDK

An application that needs data from Claude, and not prose, can use structured outputs. The feature constrains Claude's response to a specific JSON schema, which makes structured data easier to extract. In the Anthropic Ruby SDK, the expected format travels in the `output_config` parameter, and one way to describe it is a Ruby class.

That class inherits from `Anthropic::BaseModel`. Each field is declared with `required` or `optional`, followed by a name and a type. A field can take a `doc:` description, and a bare `doc "..."` line describes the class as a whole. When a field holds a list of other models, its type is written with `Anthropic::ArrayOf`, and `min_length` and `max_length` bound the list.

```ruby
class FamousNumber < Anthropic::BaseModel
  required :value, Float
  optional :reason, String, doc: "why is this number mathematically significant?"
end

class Output < Anthropic::BaseModel
  doc "some famous numbers"

  required :numbers, Anthropic::ArrayOf[FamousNumber], min_length: 3, max_length: 5
end
```

Here `Output` asks for three to five `FamousNumber` entries, each with a mandatory `value` and an optional `reason`. The class itself is handed to `messages.create`, where `anthropic` is an `Anthropic::Client`:

```ruby
message = anthropic.messages.create(
  model: "claude-sonnet-5-6",
  max_tokens: 1024,
  messages: [{role: "user", content: "give me some famous numbers"}],
  output_config: {format: Output}
)

message.parsed_output
# => #<Output numbers=[#<FamousNumber value=3.14159... reason="Pi is the ratio...">...]>
```

No manual JSON handling follows the call. Because `output_config` was set, the SDK parses the response and validates it against the model class automatically. `parsed_output`, a convenience method on the `Message` object, gives back an `Output` instance. It can also return `nil`, so calling code should check the value before using it.